**Questions and answers about the anthropics/claude-for-legal repository**

*What is the repository made of, and how is it licensed?*
Claude for Legal is Anthropic's collection of agents, skills and data connectors for legal workflows. Everything in it is markdown and JSON. The license is the Apache License, Version 2.0, and the copyright line reads 2026 Anthropic PBC.

*How do changes get in?*
A contributor forks the repository, makes edits and opens a pull request.

*Is there a check to run before pushing?*
Yes, for cookbooks. Running `bash scripts/test-cookbooks.sh` performs a dry run of every managed-agent cookbook and lints orchestrator tool scope.

*How can someone try a skill written by the community?*
The command `/legal-builder-hub:skill-installer` is used to test a community skill in one's own environment.

*Does the hub install whatever it is given?*
No. Before installing any skill, the hub runs `/legal-builder-hub:skills-qa` against it, and anything that fails is rejected.

*What does that review measure?*
It scores the skill against the Legal Skill Design Framework, which consists of nine design parameters, three legal failure modes and a trust-surface check.

*Is there a plugin for Westlaw research?*
The cocounsel-legal (Thomson Reuters) plugin has one command, `/cocounsel-legal:deep-research`. It runs Westlaw Deep Research by starting the research, polling it and presenting a fully cited report. Like every output from these plugins, the report is subject to attorney review and is not legal advice.